**Can my model return a summary when my code asks for one?**

Through the Messages API on the Claude API, the answer is yes for Claude Haiku 5.5 and for four Sonnet models: Claude Sonnet 4.6, 5, 5.5 and 5.6. Six Opus models qualify: Claude Opus 4.6, 4.7, 4.8, 5, 5.5 and 5.6. So do Claude Fable 5, 5.1 and 5.2, along with Claude Mythos Preview and Claude Mythos 5, 5.1 and 5.2. Other platforms have their own lists. The capability is on-demand compaction, a beta requiring the `compact-2026-09-04` header.